**How long after negotiated pricing kicks in should the HIPAA option show up?**

On Claude Models on Google Cloud (Anthropic managed), the **HIPAA compliance** card in the Claude Console can take a day or more to appear after your negotiated pricing with Anthropic takes effect, so a missing card on the first day isn't a fault. While you wait, confirm the other two requirements: the organization has no zero data retention (ZDR) arrangement, and you opened the Console with the `roles/claude.admin` role. If your organization doesn't meet the requirements, or the card still hasn't appeared, contact your Anthropic account representative or the Anthropic sales team at https://claude.com/contact-sales. Enabling HIPAA readiness is permanent.